About 55k tokens can go to tool definitions when a Claude API application connects several servers, such as GitHub, Slack, Sentry, Grafana and Splunk, and loads everything up front. Those tokens are spent before Claude starts the task. Bringing in just the 3–5 tools that a particular request calls for typically cuts this overhead by more than 85 percent. The feature that delivers the saving is the tool search tool, supported on Claude 4.5 and later models.